In Anthropic's `k12-lesson-differentiation` skill, a revision aimed at one tier (below, at or above grade level) goes in that tier document's blocks within `differentiation.json`. It is never made by forking shared content. The edit must also keep two things from the subject file: the R4 rules, which cover below-level scaffolds with a density cap, and the R7 fade pattern, which belongs to the rule on within-level progressive scaffolding.